**Can I take saved Claude Mythos 5.2 conversations from one account and continue them under another? I assumed a transcript is just JSON that works anywhere.**

The thinking blocks in the transcript are tied to where they came from. When a request contains Claude Mythos 5.2 `thinking` blocks produced by another account, the Claude API drops them, so the model continues without that earlier reasoning. To preserve it, replay each stored conversation through the account that produced it, or through an account linked to that one. If your replay job draws on conversations from several accounts, route each conversation individually on that basis. Claude Fable 5.2 thinking blocks follow the same rule.